Marketing cookies listed for Anthropic's websites all come from third parties, and each one has targeted marketing as its purpose. Six companies supply them: Google, Facebook, Reddit, TikTok, Twitter and Microsoft. Google's entry covers various Google Advertising cookies with various domains and lifespans. Marketing cookies are not necessary to deliver Anthropic's Services.